**A conversation before launch: two engineers plan roles and logging**

Priya and Tomas were preparing a support chatbot on Claude Models on Google Cloud (Anthropic managed), and Tomas was drafting the Google Cloud IAM grants.

"The chatbot backend sends messages, and the dashboard reads results," he said. "Should the backend get both the viewer role and the user role?"

Priya said one role was enough. The three predefined roles are nested: `roles/claude.user` (Claude User) includes everything in `roles/claude.viewer` (Claude Viewer), and `roles/claude.admin` (Claude Admin) includes everything in `roles/claude.user`.

"So what does Claude User add?"

"Every other permission on workspace resources," she answered. "The backend gets `messages.create` and `messages.countTokens` from it. `environments.processWork` is another example."

Tomas turned to the dashboard, which displays batch results and lets staff download uploaded files. He expected the downloads to need a larger role. Priya explained that Claude Viewer holds every `get` and `list` permission on workspace resources, and that those cover file content and batch results. She added one limit: if the dashboard ever gains a box for trying out a prompt or counting its tokens, Claude Viewer won't be sufficient, because that role can't send messages or count tokens.

His last question was about debugging. "If I want to see the backend's calls in the audit logs, where do I look?"

Priya told him that the service has two audit log types, Data Access and Admin Activity. Data Access is the type for a route unless stated otherwise, and it applies to the Messages, message batches, models, files, and skills routes. "Data Access logs have to be turned on," she said, and Tomas added that step to the launch checklist.